A plumber's monthly search advertising bill keeps rising while bookings stay flat. He suspects that he is paying for clicks from searches that never lead to a job, but he can't tell which ones.

The Opus Growth plugin, listed in the Claude marketplace, describes a feature for this under the heading "Finds wasted spend". According to the listing, it names the Google Ads and Microsoft Advertising search terms and the campaigns that spend without sales, and it prepares a pause preview for them. A pause preview shows the proposed pause before it takes effect. The listing says that changes are applied only after the user confirms, so the plumber would review the named search terms and campaigns and then decide whether to approve the pause.